Claude surveys come with a warning for regulated customers, including HIPAA customers: regulated data, such as PHI (protected health information), should not be put into survey responses. Surveys are short in-product questions whose answers go to the organization's admins. The feature is in beta for Enterprise plans, and organizations using customer-managed encryption keys (CMEK) can't use it while the beta lasts.